# One Provider, Several Platforms

The Anthropic Terraform provider (beta) works with the Claude API and with three cloud offerings. The `platform` argument in the provider block selects a cloud offering, and each one expects its own companion arguments.

| Offering | `platform` | Other arguments to set | `organization_id` |
|---|---|---|---|
| Claude Platform on AWS | `"aws"` | `aws_region`, `aws_account_id`, `workspace_id` | refused |
| Claude Models on Google Cloud (Anthropic managed) | `"google_cloud"` | `google_cloud_project`, `workspace_id` | refused |
| Claude Managed Agents on Amazon Bedrock | `"bedrock"` | `aws_region`, `aws_account_id` | left out |

The Claude API treats the organization differently from all three rows. There, `organization_id` is required. Nothing but the provider block can set it, so the usual arrangement is a declared variable filled from `TF_VAR_organization_id`. The value is the UUID displayed on the Claude Console's Organization settings page, and `ant auth status` prints it after a login.

Claude Platform on AWS and Claude Models on Google Cloud share three traits. Both reject `organization_id` and `profile`. Both rely on the cloud's own credentials, so Claude API credentials are not the ones used. Both also expose a smaller set of resources, which is worth checking before porting a configuration written for the Claude API.

The two Amazon offerings are easy to confuse, since each takes `aws_region` and `aws_account_id`. They are distinct values of `platform`. The `"aws"` setup also includes `workspace_id`. The `"bedrock"` setup limits a configuration to the Amazon Bedrock resource types, and it identifies an agent's model by an inference profile ID, for example `us.anthropic.claude-sonnet-5-5`.